**Questions and answers: how a canva-creator campaign is finished**

*Which tool is this about?*
Canva-creator is a skill in Anthropic's small-business plugin. Its last stage, Stage 5, stages social posts in HubSpot, which requires Marketing Hub Professional.

*Where does the HubSpot campaign get its details?*
The campaign name and the start and end dates come from the posting calendar and are sent with `POST /marketing/v3/campaigns`.

*What goes into each staged post?*
Every `Canva (social)` row becomes a `POST` to the HubSpot Social API. The approved caption goes in `content.body`, and the permanent PNG URL exported from Canva goes in `attachments`. The `channel` field holds the HubSpot account ID that corresponds to the calendar's channel. The `scheduledAt` field takes an ISO 8601 datetime that the skill verifies is in the future before calling, and `status` is set to `SCHEDULED`.

*How does the owner see what was queued?*
The skill calls `GET /marketing/v3/social/posts?status=SCHEDULED`, displays the list, and links directly to the campaign view in HubSpot.

*Is the final report only text?*
No. At the final checkpoint an HTML artifact accompanies the text summary without replacing it. It contains the posting calendar as a table, with a per-channel status pill on each row reading scheduled, drafted or handoff.

*Can the owner review the copy in that artifact?*
Yes. Each row has a staged-post panel showing the approved caption or email copy together with its export PNG link.